**What a connection is, and what a linking error does to it**

In Claude Platform OAuth linked billing (beta), "connection" names the record joining a customer's Claude organization to one of the app's user profiles. Linking is the step that makes this record. When linking fails, `auth.claude.com` reports the error in one of two places: on the app's redirect URI or in the response to the code exchange. Either way, the attempt makes no connection.